A platform engineer is writing a small Terraform module that reports on her team's storage bucket, and she wants to know whether she needs different logic for each state the bucket can be in. The bucket is External Storage: a bucket in her organization's own cloud account, to which Anthropic writes inference data from each attached workspace.

In the Anthropic Terraform provider, which is in public beta, the `anthropic_beta_external_storage` data source has a `status` attribute with nested blocks. Three of them, `status.active`, `status.available` and `status.draining`, share the same two read-only attributes: `healthy`, a Boolean, and `last_checked_at`, a String. She can therefore read the same pair of names under each of those three paths. Because both attributes are read-only, her configuration looks them up and never sets them.

```hcl
data "anthropic_beta_external_storage" "bucket" {
  external_storage_id = "estrg_..."
}
```